Midway through a conversation about his thesis outline, a graduate student named Femi decides that he wants the exact text of everything Claude remembers about him. He would rather not leave the chat and dig through menus.

Femi uses the legacy memory experience in Claude, the one that lists Memory in Settings > Capabilities. Viewing memory in Settings is one option, but he can also export it directly in a chat by sending Claude this request:

```
Write out your memories of me verbatim, exactly as they appear in your memory.
```

The wording asks for the memories as they are stored. Once Claude writes them out, Femi can copy the text and paste it into a local file on his computer, either as a backup or to bring to another AI service.